Knowing a message's ID isn't enough to fetch it for review. One of the organization's Safety Cases from Anthropic has to list the message first. Anyone reading on Claude Models on Google Cloud (Anthropic managed) or Claude Platform on AWS meets this condition on each request, and on Claude Platform it binds reads made with an access token. It is one of the limits on message reads in the beta Safety Cases API.